# Self-test: consistent output on Claude Platform

Answer each question before reading on.

**1. List the prompting techniques Anthropic names for more consistent Claude responses, and flag any with a model limit.**

There are four: specifying exact formats, prefilling responses, constraining with examples, and grounding answers in retrieval. Prefilling, which means writing the start of the `Assistant` turn yourself, is unsupported on Claude 4.6 and later models and on Claude Mythos Preview.

**2. How can one sentence of a prompt describe a JSON object with nested data?**

It names every key and states the shape beside it:

```text
output in JSON format with keys: "sentiment" (positive/negative/neutral), "key_issues" (list), and "action_items" (list of dicts with "team" and "task")
```

A full answer adds the caveat that JSON required to follow a schema belongs with the structured outputs feature, unless more flexibility is needed than a schema allows.

**3. In Anthropic's customer-feedback example, what did that request return for an unhappy user's comment?**

The object had `"sentiment": "negative"`, an array of strings under `"key_issues"`, and an array of objects under `"action_items"`. One of those objects was `{"team": "Product", "task": "Conduct usability testing and iterate on UI based on findings"}`.

**4. An XML template contains the fragment below. What does the third line mean?**

```text
<action_items>
    <item>Action item.</item>
    ...
</action_items>
```

It signals that `<item>` repeats. Anthropic's sales report template used the same marker after `<product>` and `<region>`, and the example's response held three action items, three products and three regions, each matching its sample.